**Compiler can't find `AnthropicClientAsync` under `com.anthropic.client.okhttp`. Correct imports? And does its builder differ?**

The two asynchronous classes of the Anthropic Java SDK sit in different packages. `AnthropicClientAsync` is in `com.anthropic.client`, and `AnthropicOkHttpClientAsync`, which you use to create the client, is in `com.anthropic.client.okhttp`:

```java
import com.anthropic.client.AnthropicClientAsync;
import com.anthropic.client.okhttp.AnthropicOkHttpClientAsync;

AnthropicClientAsync client = AnthropicOkHttpClientAsync.fromEnv();
```

Configuration needs no relearning. Whatever options the default synchronous client supports, such as the API key or the base URL, the asynchronous client supports too. What changes is the return types: most of its methods hand back a `CompletableFuture`. For example, `client.messages().create(params)` returns `CompletableFuture<Message>` where the synchronous client returns `Message`, so you also need to import `java.util.concurrent.CompletableFuture`.